**Q: Nobody at our nonprofit would tell an outright lie in a proposal. So what dishonesty should we actually be watching for?**

Small overstatements. The drafting reference for grant-rfp-writer, a skill in Anthropic's Small Business plugin, says the realistic failure is not a bold lie. It lists five examples:

- "Served over 500 students annually" when the real figure is 380
- A staff bio saying "certified" when the certification lapsed
- A partnership listed before the partner agreed
- A past contract described at a scope slightly larger than it was
- An outcome percentage nobody can source

The reference points out that every one of these is checkable, and that several of them do get checked.